**Checking that an MCP server answers 2026-07-28 clients**

A Model Context Protocol (MCP) server can pass a default Inspector run without showing that it handles the 2026-07-28 revision, since the Inspector starts in the `legacy` era and tries only the 2025-era handshake there. To confirm support for newer clients, request the tool list from the built server in the modern era, then repeat with `legacy` to cover older clients. For a Node server at `build/index.js`, the Inspector CLI option that does this is `--protocol-era modern`:

```bash
npx @modelcontextprotocol/inspector --cli node build/index.js --protocol-era modern --method tools/list
```